**The `env` key in Claude Code's `settings.json`**

The `env` key in a Claude Code `settings.json` file holds environment variables as name and value pairs. If the file isn't there yet, create it. This example, in `~/.claude/settings.json`, sets two variables:

```json
{
  "env": {
    "API_TIMEOUT_MS": "1200000",
    "BASH_DEFAULT_TIMEOUT_MS": "300000"
  }
}
```

Claude Code reads these entries directly from the file, which means they apply however `claude` was started.